Two internal tools that would never have received staff of their own got built anyway, because a team used Claude to build them. The tools were an AI cost-and-forecasting system and a set of agents for debugging other agents. The claim that neither would have been staffed, and that both now exist, comes from Emre Yamangil, Principal Machine Learning Engineer at EvenUp, the personal injury legal AI startup, as quoted in Anthropic's case study.